**`client.Organization.ServiceAccounts`: `New`, `Get`, `Update` (Anthropic Go SDK)**

`client.Organization.ServiceAccounts` handles an organization's service accounts in the Anthropic Go SDK. `New` sends an `anthropic.OrganizationServiceAccountNewParams` body to POST /v1/organizations/service_accounts. `Get` calls GET /v1/organizations/service_accounts/{service_account_id}. `Update` sends an `anthropic.OrganizationServiceAccountUpdateParams` body to POST /v1/organizations/service_accounts/{service_account_id}. All three return `*anthropic.ServiceAccount`.

```go
client.Organization.ServiceAccounts.New(ctx context.Context, body anthropic.OrganizationServiceAccountNewParams) (*anthropic.ServiceAccount, error)
client.Organization.ServiceAccounts.Get(ctx context.Context, serviceAccountID string) (*anthropic.ServiceAccount, error)
client.Organization.ServiceAccounts.Update(ctx context.Context, serviceAccountID string, body anthropic.OrganizationServiceAccountUpdateParams) (*anthropic.ServiceAccount, error)
```